**Pasting a second block with an existing name into self-hosted Managed Agents settings**

Adding a new `mail` block to a settings file that already contains one gives a self-hosted Claude Managed Agents server two sections with an identical name. Merge the pair into one, and then restart the server. The same remedy applies to any repeated section name. The server log flags the duplication with a message containing `a key is written twice`.